**Which request carries the MCP servers and skills in Claude Managed Agents, and how do I edit them later?**

They belong to the agent, the persisted config that sessions reference. `model`, `system`, `tools`, `mcp_servers` and `skills` are all top-level fields of `POST /v1/agents`. Don't pass `model`, `system` or `tools` as top-level fields to `sessions.create()`.

To change the config afterwards, send `POST /v1/agents/{id}` with the existing agent's ID instead of creating a second agent. One exception applies: if the agent is managed as a version-controlled file with the `ant apply` CLI command, edit the file and re-run the command. An update made outside the files makes the next `ant apply` refuse to run.